**Claude answers a question while a transcription continues**

A user asks which file is being processed, and Claude replies in text although the transcription tool it started is still busy. No tool call comes with the reply, and no `wait` call is pending. Nothing has gone wrong: with async tools on the Claude API, Claude can pause like this to answer the user, or to report on one finished call while another runs. The application holds on until some running call has output to deliver. Such a response carries a `stop_reason` of `end_turn`.